**The "isn't recognized" model warning in Claude Code**

A warning like this one appears when Claude Code doesn't know the session's model ID, for instance a gateway name:

```text
⚠ Model "my-gateway-opus" isn't recognized · context assumed to be 1m tokens · ...
```

The size in the message is the context window that Claude Code assumes for that ID, and it auto-compacts the conversation to fit that size. When the stated size matches the model's real window, there is nothing to fix. The warning stops showing at session start on that ID once Claude Code recognizes the ID or uses a window that you supplied.